**Who owns the CloudTrail setup for Claude Platform on AWS, us or Anthropic? And what falls outside it?**

You own it. AWS CloudTrail is configured inside your own AWS account. Its reach is defined by the AWS gateway: any request passing through that gateway can be captured, although operations classified as Data events, such as inference, need explicit data event logging with extra charges.

The blind spot is Claude Console traffic that reaches Anthropic directly. Some Console pages don't go through the AWS gateway, and CloudTrail can't capture requests from those pages.

Turning logging on doesn't widen who can see your content. Neither AWS nor Anthropic gains access to it beyond what is necessary for billing and for operating the service.